**Q: Tools render ahead of the messages, so surely a late definition shifts the whole prompt and breaks caching no matter where I put it?**

Editing the `tools` array does invalidate the prompt cache, but a definition sent by value doesn't touch that array. With the `inline-tools-2026-09-15` beta header on the Claude Messages API, the definition travels in a `tool_addition` block inside a newly appended `role: "system"` message. Everything before it is unchanged, so the cache hits and that one message is the only new input processed.

There is one condition. `tools` must contain at least one non-deferred tool, meaning one not declared with `defer_loading: true`, which keeps the start of the rendered prompt from changing. A tool search tool counts as non-deferred. Without such a tool, the first tool defined by value costs one full cache miss.